A freight company's route-planning agent writes a history line each time a shell command finishes, from several different places in its code. The history looks complete until a command kills the shell, and that command is the one entry missing.

For the Claude API's bash tool (`bash_20250124`), where the application runs the commands Claude requests, a dependable audit trail comes from routing every command through one wrapper. The wrapper records the command before it runs and the output after it completes, so a command that hangs or breaks the session still leaves a record. In this Python version, `session` is the application's persistent bash session object, whose `execute_command` method runs a command and returns its output:

```python
import logging

logging.basicConfig(level=logging.INFO, format="%(asctime)s %(message)s")


def execute_and_log(session, command):
    logging.info("command=%r", command)
    output = session.execute_command(command)
    logging.info("output=%r", output[:200])  # first 200 characters
    return output
```